**Those Postgres variables are empty in my shell**

*Preparing a Docker Compose backup test for self-hosted Claude Managed Agents. `$POSTGRES_USER` and `$POSTGRES_DB` aren't defined on my host, so I figured I'd hardcode my username and database name. OK?*

Keep them exactly as written. The `postgres` container sets both variables, and the test commands run `psql` and `pg_restore` inside that container through `docker compose exec`. The loading half shows how they appear:

```bash
docker compose exec -T postgres sh -c 'pg_restore -U "$POSTGRES_USER" -d "${POSTGRES_DB}_restored" --no-owner --exit-on-error'
```

What you do replace in the test commands are the file names `cma_server-<old-version>.dump.age` and `cma-backup.agekey`, which stand for the paths of your backup and its backup key.